The charter of the MCP Core Primitives Working Group, dated 2026-11-11, stated that Model Context Protocol client implementations have no stability guarantee for tool result types. It described three ways in which the schema of a result can vary even when the tool and its inputs are the same: across calls, across time, and across clients. The group lists this as one of its three in-scope problems.